**I activated my bucket with the Python SDK and it reads `available`. What call comes next, and what changes?**

Next you attach the Google Cloud Storage bucket by updating each workspace that should use it. Enterprise Frontier Safeguards (EFS) is in beta, and the call passes `betas=["efs-2026-10-01"]`:

```python
client = anthropic.Anthropic()

workspace = client.beta.organization.workspaces.update(
    "wrkspc_01AbCdEfGhJkLmNpQrStUvWx",
    inference_data_privacy={
        "safeguards_storage": {
            "type": "external",
            "external_storage_id": "estrg_01SDCCSbTxrXDpWc1phhtcfK",
        },
        "human_review": {"type": "disabled"},
    },
    betas=["efs-2026-10-01"],
)
```

The `estrg_` value identifies the External Storage, Anthropic's record of your bucket. When the request succeeds, its status becomes `active`, and you can no longer delete it. That status doesn't show that data has started landing, because an attach doesn't take effect right away. Confirm that objects arrive before you send traffic that you need stored in the bucket.